# Note to a new teammate: when to send a beta header with Claude API tools

You asked which Anthropic-provided tools need a value in the `anthropic-beta` header. Most need none.

Start with the server tools, which Anthropic runs. All of these types work without a beta header:

- Web search: `web_search_20250305`, `web_search_20260209`, `web_search_20260318`
- Web fetch: `web_fetch_20250910`, `web_fetch_20260209`, `web_fetch_20260309`, `web_fetch_20260318`
- Code execution: `code_execution_20250825`, `code_execution_20260120`, `code_execution_20260521`
- Tool search: `tool_search_tool_bm25_20251119`, `tool_search_tool_regex_20251119`

The two server exceptions are the advisor tool and the MCP connector. Pair `advisor_20260301` with `advisor-tool-2026-03-01`. For `mcp_toolset`, find out which header our platform accepts among `mcp-client-2025-11-20`, `mcp-client-2026-09-15` and `mcp-client-2026-11-21`. That header is also the connector's version marker, since its type has no date.

Client tools have Anthropic's schema, and our own code executes them. No beta header applies to memory (`memory_20250818`), bash (`bash_20250124`), the text editor (`text_editor_20250728` or `text_editor_20250124`), browser use (`browser_toolset_20260801`, the first version of that tool) or wait (`wait_20261101`, part of async tools).

Computer use is the client tool where the answer depends on the version:

| `type` | Status | Beta header |
| --- | --- | --- |
| `computer_toolset_20260801` | Stable successor | None |
| `computer_20251124` | Beta | `computer-use-2025-11-24` |
| `computer_20250124` | Beta | `computer-use-2025-01-24` |

Each of the two beta versions is available on the models listed for it, so confirm that the model you target is on that list before you use one.